Some Zoom Video SDK features on Windows need COM, so the session join example in the partner-built Zoom plugin brackets its whole run with two calls:

```cpp
CoInitialize(NULL);
// ...
Cleanup();
CoUninitialize();
```

Between them, `LoadConfig("config.json")` reads `jwt`, `session_name`, `password` (empty if absent) and `user_name` ("Bot" if absent). `InitializeSDK()` and `JoinSession()` run next, followed by the Windows message loop, and `Cleanup()` releases the SDK before COM is shut down. The function that strings these steps together is the example's `main()`.